**Q: How does a multi-agent-swarm agent actually tell the coordinator it's idle? Is it some kind of API call?**

It types into a tmux session. The multi-agent-swarm Claude Code plugin's hook `hooks/agent-stop-notification.sh` reads `coordinator_session`, `agent_name`, `task_number` and `pr_number` from the frontmatter of `.claude/multi-agent-swarm.local.md`, builds a message, and sends it with `tmux send-keys`:

```bash
NOTIFICATION="🤖 Agent ${AGENT_NAME} (Task ${TASK_NUMBER}, PR #${PR_NUMBER}) is idle."

if tmux has-session -t "$COORDINATOR_SESSION" 2>/dev/null; then
  tmux send-keys -t "$COORDINATOR_SESSION" "$NOTIFICATION" Enter
  sleep 0.5
  tmux send-keys -t "$COORDINATOR_SESSION" Enter
fi
```

The message goes out only when `tmux has-session` finds the session named in `coordinator_session`; otherwise nothing is sent. After the text and its Enter, the script waits 0.5 seconds and sends a second Enter.